# Troubleshooting: a Claude Opus 4.1 agent after switching to Claude Fable 5.2

When a Messages API agent written for Claude Opus 4.1 or earlier misbehaves on `claude-fable-5-2`, check whether one of these migration steps was skipped.

**The loop meets a stop reason it has no branch for.** A stop reason says why a response ended. Add handling for `refusal` and `model_context_window_exceeded`.

**An exact comparison on a tool argument fails.** Code that matches a tool call's string parameters exactly must allow for trailing newlines. In Python:

```python
if value.rstrip("\n") == expected:
    ...
```

**Hand-written parsing of tool input breaks.** Anyone coming from Claude Opus 4.5 or earlier should read tool input with a standard JSON parser.

**The agent still declares old tool versions.** Upgrade the text editor, code execution, and computer use tools to their latest versions. The text editor's name must be `str_replace_based_edit_tool`, and code relying on its `undo_edit` command should be deleted.

**Requests still end with an assistant prefill or send `output_format`.** From Claude Opus 4.5 or earlier, move the prefill's intent into system prompt instructions and use `output_config.format`. With customer-managed encryption keys, send neither format parameter and validate the JSON yourself.

**Old beta headers remain.** Remove `token-efficient-tools-2025-02-19` and `output-128k-2025-02-19`, which belong to the Claude Opus 4.1 or earlier steps. The Claude Opus 4.5 or earlier steps also cover this agent, so remove `effort-2025-11-24`, `interleaved-thinking-2025-05-14`, and `fine-grained-tool-streaming-2025-05-14`, then enable fine-grained streaming on each user-defined tool that requires it.